The `platformSettings` query in the TRES MCP GraphQL API accepts four filter arguments, all optional and combinable as needed. `platform`, of type `Platform`, selects a specific chain or exchange. `internalAccountId`, an `Int`, selects a specific wallet. `settingsId`, a `String`, matches the storage key exactly, while `settingsId_Icontains`, also a `String`, matches it partially, so that "ethereum" matches "ethereum_714128". A call filtered by chain looks like `platformSettings(platform: ETHEREUM)`.